In a language-tutoring marketplace, schools pay for their own Claude usage while freelance tutors simply log in with their Claude accounts. A developer writes a helper that treats any stored ID beginning with `ocon_` as a school's billing link, and tutors start appearing on the billing dashboard.

The helper misreads the prefix. Claude Platform OAuth calls the record of any link to your app a connection, and connections of both kinds have IDs that start with `ocon_`. A school's link is a customer connection: it ties the school's Claude organization to a user profile, the record in the marketplace's own Claude organization that stands for that school. A tutor's login is a sign-in connection, tying one person's Claude account to the app. The marketplace should save the kind alongside each ID.

This is beta, prerelease software whose behavior can change, and it might not be suitable for production use.